Staying within your usage tier's rate limits and monthly spend cap doesn't account for every constraint on Claude Platform on AWS. A team planning a sharp increase in traffic to one model has a third thing to consider: there is a cap on how quickly the organization's token usage on that model can increase. The limits that impose this cap are called ramp limits.